**Cost and speed benefits of prompt caching**

Prompt caching gives Claude requests two advantages: those that use cached content are cheaper to execute, and they are faster. Cached content is input whose preprocessing work (tokenizing, creating embeddings, adding context) was stored by an earlier request. The benefit goes to follow-up requests that read from the cache, while the initial request is the one that writes to it. This applies to developers building on Claude with Amazon Bedrock who resend the same content.